**A teammate says I must pass `--beta thinking-binding-controls-2026-08-01` to `drop_block_probe.py` or it measures nothing. True?**

That isn't needed. The preserved-thinking probe includes the `thinking-binding-controls-2026-08-01` beta value on every request by itself. The `--beta <value>` option is for the other betas that your production requests carry, so that the probe's calls resemble real traffic:

```text
python3 shared/preserved-thinking-migration/drop_block_probe.py --self-test --model <the target model id> --yes --beta <value>
```

On the Claude API the bare command, with no `--beta` at all, is enough for the self-test.